**Q: My team runs its campaigns in OneSignal. If we hook an AI agent up to it, am I right that the agent can look around the platform itself, and we don't have to paste data into a chat?**

Yes, going by OneSignal's listing in the Claude marketplace. It says the OneSignal MCP (Model Context Protocol) server gives AI agents direct access to OneSignal's customer engagement platform. Five things are named for agents to explore there: users, segments, messages, templates, and analytics. Several of the server's tool names line up with those areas, including `get_user_identity`, `list_segments`, `list_messages`, and `get_template`.